**From "let's refine the rubric" to "I ran it"**

Midway through a discussion about how to score a Claude app's answers, it can be tempting to launch a handful of cases and see what happens. Those few cases are already paid calls, and the person who owns the eval has not agreed to the design yet. Sliding quietly from refining the rubric into executing the eval is the failure known as running before the user says go. The remedy is to close the open questions and obtain explicit approval ahead of any paid call.